**I mostly write in another language and can only read Python. Am I locked out of Claude Academy's context course? What else do I need first?**

You aren't locked out. The code in the Claude Academy course on giving Claude the right context is Python, and being able to read it is enough.

There are two other prerequisites. You should already have made a first request to Claude. For the agent lessons, you should also know tool calls and the agent loop. If those two topics are new to you, the Claude Platform 101 course teaches them. They come up because the context course uses the Messages API, where you write each request and any agent loop yourself.